An appliance maker's support engineer, Lucía, has hundreds of product manuals. She wants Claude to answer questions from them, and today she hunts for the right page herself and pastes it into the prompt.

She should study Retrieval Augmented Generation (RAG), which has a module of that name in the Claude Academy course "Claude with Google Cloud's Vertex AI". After an introduction, the lessons are Text chunking strategies, Text embeddings, The full RAG flow, Implementing the RAG flow, BM25 lexical search, A Multi-index RAG pipeline, Reranking results, and Contextual retrieval.

The chunking lesson relates to how Lucía divides long manuals into pieces. The two RAG flow lessons present the whole flow and then its implementation. BM25 lexical search, the multi-index pipeline, reranking and contextual retrieval come afterward, and a quiz on Retrieval Augmented Generation ends the module.